A consultant running outbound for his small agency makes two requests of Claude: write a first email to a lead, and find more companies to approach. For the second, he gives no hint of which companies he wants.

The my-company-context.md reference in the Common Room plugin, found in Anthropic's knowledge-work-plugins repository, describes how knowledge of the user's company serves both. When composing outreach, it feeds the value bridge, where the pitch is grounded in the user's specific product and positioning. In prospecting, criteria from the user's ideal customer profile (ICP) are used as default filter suggestions. That second use carries a condition: it applies when the user doesn't specify criteria, as with the consultant's open-ended request.